Late on a release night, Daniel, a game studio's build engineer, sends instructions to an agent session that works with files from Amazon S3. The call succeeds, but he then learns that the working environment never came up. His instinct is to resend the instructions.

He should not. In the beta Managed Agents API on Amazon Bedrock, a session that has an `s3_mount` or `s3_object` resource treats Send Events (`POST /anthropic/v1/sessions/{session_id}/events`) in a particular way. The request does not wait for the session's sandbox, and it still succeeds if the sandbox does not start. A successful response in such a session is therefore no proof that the sandbox is running.

Messages the session accepted are kept if the sandbox does not start, so Daniel's instructions are already stored and should not be sent again.